With executive sponsor David Oyelaran leaving Pelledryn Data Sciences, the renewal conversation should happen sooner if possible, while he is still there for a warm handoff. Sarah Vance, the day-to-day owner and best remaining advocate, needs a closer relationship, and the new sponsor should be met once named, with a value story prepared. A standard renewal is explicitly ruled out. In the Agent SDK workshop's account-intelligence breakout from Anthropic, these steps form the gold recommended play for A-2201, described as a champion-transition situation.